The graduate students in Dr. Okafor's design seminar use AI tools every day. They grow restless when he walks through the AI Fluency Framework in a fixed order, because their real projects never unfold so neatly.

For a group like this, Claude Academy's course on teaching AI Fluency describes the non-linear approach. The educator starts anywhere in the framework and moves flexibly between its competencies: Delegation, Description, Discernment and Diligence. More experienced students benefit because the approach reflects real-world complexity. Dr. Okafor might open with Discernment, turn to Delegation when a student's project raises it, and return to the other competencies as the discussion calls for them. The recommendation depends on his students' experience. Beginners who need structure and sequential skill building are best served by the linear approach, which runs step by step from Delegation to Diligence.